Someone who keeps Uptime and Telemetry data in Better Stack may want an agent to respond to an incident, manage an uptime monitor, put together a dashboard, or run a query over logs and metrics using natural language. The Claude plugin marketplace offers a plugin whose description promises exactly these abilities by connecting Claude to that data. It is the Better Stack plugin for Claude.